**Sessions that wait on a laptop with two sources of settings**

A help desk technician gets a ticket from a data scientist: sessions in Claude Desktop are waiting rather than starting. The laptop was set up during a pilot and still defines its own inference connection, meaning the connection through which the app reaches the model. It also has `bootstrapUrl`, the managed key for bootstrap remote configuration from a server.

That combination matches a change in Claude Desktop v20.24353.0 (2027-01-05). On a device that has `bootstrapUrl` and also sets its own inference connection, sessions waited for the server once it had named a different connection.

The technician checks the three conditions: `bootstrapUrl` is set, the device has its own connection, and the server has named a different one. All three hold, so the sessions are waiting for the server, and he looks there next.